**Q: A function in the `ant` CLI returns an error that might contain control characters. I believe those get escaped later, so I shouldn't flag it. Do I have that right?**

You do. REVIEW.md in anthropics/anthropic-cli tells reviewers not to report control characters in a returned error, because `cmd/ant/main.go` escapes them when it prints the error. The same do-not-report list includes two housekeeping items that could catch a reviewer's eye. A test that uses `t.Setenv` or the package-level `Command` is not flagged for lacking `t.Parallel()`, and a `bump go sdk` line under Chores in `CHANGELOG.md` is not flagged either.